Sticky notes and a text file called keys.txt are how a solo developer of a tabletop-campaign planner keeps track of her Claude API keys. She would prefer having no long-lived secret to look after while she works on her laptop. She also plans to run the planner in a container later.

For the laptop, the `ant` CLI (Anthropic's command-line tool for the Claude API) offers an OAuth profile, which is a stored login that replaces a static key:

```sh
ant auth login
```

The command opens a browser, exchanges the sign-in for a short-lived token and stores a profile, so she has no static key to manage.

The container needs a different answer. Interactive login is meant for development on your own machine. Non-interactive workloads such as CI, servers and containers should authenticate with Workload Identity Federation instead.